Hector has a SCIM base URL and a token from the Claude for Government web portal, yet none of his county agency's groups have shown up there. He generated the two values and stopped.

The rest of directory sync (SCIM provisioning, the optional feature that brings in users and groups from an identity provider) is set up on the provider's side. In the provider's provisioning settings, Hector pastes both values, chooses the users and groups to sync, and turns provisioning on.

After the first sync, he can check the result in the portal's tenant view, where he opened **SCIM provisioning** on **Identity and access**. The groups appear under **Directory groups**. Synced people who are not yet linked to an account wait in a list on the same page.